**Component checks after uploading a plugin to claude.ai**

The component check follows the upload of a Claude plugin zip to your own claude.ai account, and it confirms each part separately:

1. For skills, open a chat and ask Claude which skills it has from plugins.
2. For the bundled MCP connector, open the plugin from your plugins page at https://claude.ai/customize/plugins/yours and add or connect it under **Connectors**.
3. For agents, if the plugin has any, start a Cowork task and confirm that they load.

On Team and Enterprise plans, an Owner adds the connector for the organization, and members connect with their own account.